**`WebSearch` and other bare-name rules**

`WebSearch`, the Claude Code tool that performs web searches, takes no specifier in a permission rule. It is allowed or denied as a whole, with the rule consisting of the name alone. Other tools such as `ExitPlanMode` and `ShareOnboardingGuide` are matched the same way when the rule should cover all their uses: write the tool name and omit the parentheses.

```
WebSearch
ExitPlanMode
ShareOnboardingGuide
```